Discovery mode is the `jwks` setting to use on an Anthropic federation issuer that represents a Microsoft Entra ID tenant in Workload Identity Federation for the Claude API. It fits because Entra publishes an OpenID Connect (OIDC) discovery document at the tenant-specific issuer URL. In the issuer record it is written like this:

```json
"jwks": { "type": "discovery" }
```

One issuer record covers one tenant, so every additional Microsoft Entra tenant you federate gets a record of its own.